A network engineer at a manufacturer allows outbound traffic only to listed hostnames. The Claude app worked when it was set to `us-east5`. After an administrator changed the region to `eu`, requests stopped getting past the firewall.

The region setting of Claude Desktop on 3P with Google Cloud's Agent Platform (formerly Vertex AI) accepts three kinds of value:

- A single region, such as `us-east5`.
- The `eu` or `us` multi-region.
- `global`.

For multi-regions and `global`, the app routes inference to a different endpoint host than it does for a single region. An egress allowlist built by hostname for `us-east5` may therefore not cover the new setting. The engineer should check the inference provider egress hosts for Claude Desktop on 3P and allow the host that matches the value in `inferenceVertexRegion`.